**Why did Keycloak issue a token to an agent that doesn't have the role?**

*I removed a role from an agent's user and assumed Keycloak would refuse the grant outright. It issued a token anyway. Did I misconfigure something?*

That is expected. When Keycloak accepts workload authorization grants signed by a self-hosted Claude Managed Agents deployment, an agent that lacks a role still gets a token. Only the MCP server's audience and scope checks stop that token, so the MCP server's owner has to complete their side of the setup.

The role removal test verifies this. For each role, remove only that role from a test agent's user and call a tool that needs it in a new session. The session's deployment log must contain `did not accept`. Then restore the role and confirm that the same call works.